**Q: I'm new to self-hosting Claude Managed Agents sandboxes on Kubernetes. Does the Helm chart handle node isolation for me, or is some of that my job?**

Much of it is your job. gVisor, the sandboxed runtime each session's pod runs under, is the boundary between model-authored commands and the node's kernel, and the `cma-sandboxes` chart can only ask for it. The rest is cluster configuration, which includes these duties:

- Run sandboxes on their own node pool, tainted so nothing else lands there, and keep the dispatcher and any other workload off it.
- Keep gVisor and the node kernel current. A sandbox escape is a gVisor or kernel bug, and both projects ship fixes regularly.
- Revisit `egress.clusterCIDRs` when the cluster's IP ranges change.

You also limit the nodes' cloud identity and keep sandboxes away from the ports their nodes listen on.